Anyone searching the anthropics/anthropic-cli repository for the source of the browser viewer that `ant beta:sessions connect --web` serves will not find it there. The repository carries only a prebuilt build of the Console session viewer, vendored as an opaque artifact. That build is kept in gzipped form and goes into the `ant` binary unchanged. Its file name is `viewer.html.gz`, in `internal/sessions/web/viewer/`.